Two developers at a consultancy compared costs in Claude Code's `/usage` view. One saw the company's discounted rates and the other saw list price, though both sign in through the same Claude apps gateway.

With Claude Code v2.1.268 or later on the server, the gateway puts the rates from its `pricing` block into the `managed` policies it serves, as the `modelPricing` managed setting. Managed policies are settings assigned by identity provider group. Developers matched by a policy see those rates in `/usage`, the status line, and OpenTelemetry.

The second developer should check two things. If he matches no policy, he receives no managed settings and stays at list price. His client also needs Claude Code v2.1.242 or later to apply the setting, or v2.1.271 or later to see a markup.